**Sending and forwarding Outlook mail from Claude Desktop**

Forwarding a message or sending a draft through the local Microsoft 365 connector involves pre-send checks, so one mail read scope must be present: `Mail.Read`, `Mail.ReadWrite`, or `Mail.Read.Shared`. The standard read set covers that, but a custom `scope` list replaces the standard set and must name such a scope itself. The write scope that allows Claude to send mail, send drafts, and forward is `Mail.Send`.